A plugin supplied to Claude Code through the `--plugin-dir` flag, the `--plugin-url` flag, the `CLAUDE_CODE_PLUGIN_DIRS` variable, or the `plugins` option of an Agent SDK app lasts only as long as that session. It starts out enabled unless its manifest contains `defaultEnabled: false` or a settings file turns it off, as here for a plugin named `draft-tool`:

```json
{
  "enabledPlugins": {
    "draft-tool@inline": false
  }
}
```

Claude Code labels all plugins loaded this way with the origin `inline`.